**How to make a first MCP connector call in Python**

These steps let Claude Opus 5.6 use the tools of a remote MCP server through the MCP connector, a beta feature of the Claude Messages API.

1. Call the beta namespace, `client.beta.messages.create`, and put `mcp-client-2025-11-20` in `betas`.
2. Choose a name for the server. Keep it short, and build it from ASCII letters, digits, hyphens and underscores alone. Claude Opus 5.6 and Claude Sonnet 5.6 can answer other names with a 400.
3. Describe the server in `mcp_servers` with its type, URL and name. Add `authorization_token` if you have one to send, since the field is optional.
4. Add an `mcp_toolset` entry to `tools`, repeating the name in `mcp_server_name`. The API requires this parameter and `mcp_servers` together.

```python
response = client.beta.messages.create(
    model="claude-opus-5-6", max_tokens=1024,
    betas=["mcp-client-2025-11-20"],
    mcp_servers=[{"type": "url", "url": "https://example/sse", "name": "example-mcp"}],
    tools=[{"type": "mcp_toolset", "mcp_server_name": "example-mcp"}],
    messages=[{"role": "user", "content": "Which tools can you use?"}],
)
```

The name `example-mcp` satisfies the naming rule, and it appears identically in both parameters.

To expose only some of the server's tools, extend the toolset entry with its two optional fields. `default_config` sets defaults for every tool, and `{"enabled": false}` there puts the toolset in allowlist mode:

```python
tools=[{"type": "mcp_toolset", "mcp_server_name": "example-mcp",
        "default_config": {"enabled": False}}]
```

The second field, `configs`, is keyed by tool name and holds overrides for individual tools.